**What happens to MCP event subscriptions when a type is removed or broken**

Adding a new optional field to an event type's schema must leave subscriptions running, because SEP-3415 (the Model Context Protocol Events extension, Final, created 2026-10-05) forbids termination for purely additive changes. Dropping an event type is different, and so is incompatibly altering its `inputSchema` or `payloadSchema` under the same name. Subscribers to that name have lost their contract, and the server SHOULD end their subscriptions using the signal for each delivery mode. Webhook subscribers, who receive events at a callback URL, get a `terminated` envelope. Push subscribers on an `events/stream` request get `notifications/events/terminated`.